"Web Component View: Breakout Rooms (What's Possible)" is a Meeting SDK web reference in the partner-built Zoom plugin, a Claude plugin for planning, building and debugging Zoom integrations that lives in Anthropic's knowledge-work-plugins GitHub repository. The document targets questions like "How do I create breakout rooms in Component View?" Component View is the web view type of the Zoom Meeting SDK that uses `ZoomMtgEmbedded`. Within the repository, the file's path is:

```
partner-built/zoom-plugin/skills/meeting-sdk/web/references/component-view-breakout-rooms.md
```